**How do I hand off Claude Tag administration without doing everything myself?**

*I'm the Owner on our Enterprise plan and I've become the bottleneck for every Slack request. One of our current Admins is willing to help.*

On Enterprise, an Owner can delegate Claude Tag in two ways. A Claude Tag admin is a member given the `Claude Tag Admin` permission, and that person can administer most of Claude Tag. A channel manager has a smaller job: the setup of the channels assigned to them.

Take care with your volunteer, since they're an Admin today. The permission comes through a custom role, and changing their role to Custom takes them off the built-in Admin role. You'll need to add other permissions for them alongside `Claude Tag Admin`.